**Briefing: what to expect in each kind of directory in claude-for-legal**

Anthropic's claude-for-legal repository is a Claude Code plugin marketplace with twelve first-party plugins, one vendor plugin and five managed-agent cookbooks. Its root CLAUDE.md says which files to expect where, and it flags some absences as already known.

**Cookbook directories follow one pattern.** Under `managed-agent-cookbooks/<name>/`, every cookbook has an orchestrator defined in `agent.yaml`, its subagents (the leaves) defined in `subagents/*.yaml`, a `steering-examples.json` file and a `README.md`.

**Plugin directories vary a little.** The layout for a first-party plugin includes `hooks/hooks.json`, the hook configuration, and most plugins ship it as an empty stub. Two plugins do not have the file at all. CLAUDE.md puts this on its list of things to leave alone and explains that, since hooks are optional, the absence is not a bug.

**Shared templates sit at the root only.** The `references/` directory, which contains the shared company-profile and dashboard templates, is found at the top level of the repository and nowhere else. No plugin directory ships it. This is at odds with several of the per-plugin `CLAUDE.md` files, which are practice-profile templates and which mention `references/` as though it were inside the plugin. The root CLAUDE.md acknowledges the mismatch as a known gap and tells contributors not to silently move the directory.